Claude Mythos and Claude Fable models, in versions 5.2, 5.1 and 5, are listed for threshold compaction on Microsoft Foundry (hosted on Anthropic), where the feature is in beta through the Messages API. Microsoft Foundry (hosted on Azure) lists none of those six models for it. Threshold compaction means that the API summarizes older context partway through a request once input tokens reach a configured threshold.